Only the supports change from tier to tier in a differentiated English language arts lesson that follows Anthropic's `k12-lesson-differentiation` skill, wherever that is pedagogically possible. Students at every level should share a topic or context, read one text, answer one writing purpose or prompt, and meet the structural challenge that the standard targets. Variation is allowed in embedded scaffolds, in optional help a teacher gives while conferring, and in how deep the extension or reflection prompt goes. The skill labels this rule R6, Invisible modifications.